Exploring careers, improving a CV or resume, and practicing for interviews are all tasks where a student can bring in AI. Doing so while keeping one's own authentic voice is a stated learning outcome of a Claude Academy course, and that course is AI Fluency for students.